**How to Prepare for Claude on Bedrock and List the Available Models**

These steps reflect the reference answers in the Claude Cookbook's Retrieval Augmented Generation guide, published July 2, 2024.

1. **Confirm which access path you are using.** Claude can be reached through Anthropic's direct API or through the Bedrock API. The direct API uses an Anthropic account and an API key. Bedrock has its own authentication and setup process, so the direct API steps do not substitute for it.

2. **Configure the AWS CLI.** This is one of the two setup requirements for Bedrock.

3. **Install a Bedrock SDK.** This is the other requirement.

4. **List the Anthropic models in your region.** The AWS CLI command takes the region through `--region` and filters by provider through `--by-provider anthropic`. For `us-west-2`:

```
aws bedrock list-foundation-models --region us-west-2 --by-provider anthropic
```

Add a query parameter to the command to get back the model IDs.

The first step is easy to get wrong, and the guide's evaluation recorded exactly that mistake. In its end-to-end test, a judge model (Claude 3.5 Sonnet) compared answers generated by Claude 3 Haiku with reference answers. One generated answer to a Bedrock question explained how to obtain an Anthropic account and API key. The judge scored it false, because it missed the AWS-specific components and described a different API access path. The judge treated that as a substantive difference in technical requirements rather than a matter of wording. A separate answer that gave the listing command with the right region, provider and query parameters was scored true.